A real-estate listing generator went through a starting prompt and three revisions. The second revision scored best and the third regressed, but the eval report treats the third as the winner.

Two ordering rules in Claude's hillclimb eval report explain it. In the hillclimb/v2 `state.json`, the `variants` array lists the versions under test, and its first entry is treated as the baseline. The winner is whichever variant id `summary.best_variant` names. When that field is missing, the last variant is assumed to have won, which is why `v3` was picked. Naming `v2` corrects it:

```json
{
  "variants": [
    { "id": "baseline" },
    { "id": "v1" },
    { "id": "v2" },
    { "id": "v3" }
  ],
  "summary": { "best_variant": "v2" }
}
```

The original prompt has to stay at the front of the array, because position decides which entry is the baseline.